**Q: I've scripted most of our workload identity federation setup for the Claude API. Can I count on updating every issuer from a script with my `org:admin` token, or are there cases where that falls short?**

There is a case to plan for. A federation issuer is an external OIDC identity provider your organization trusts, and federation rules are backed by issuers. When the issuer backs a rule whose scope is something other than `workspace:developer` or `workspace:inference`, updating it may require a Console session. An OAuth access token with the `org:admin` scope is the baseline requirement for `POST /v1/organizations/federation_issuers/{federation_issuer_id}`, but for those issuers it may not be enough. Before automating an update, check the scopes of the rules that depend on the issuer.